Roughly 72 hours, counted from when the data was sent, is how long Anthropic has on Claude Platform to recover data after a customer's Amazon S3 bucket fails. Anything still unrecovered then is deleted. Claude Platform on AWS may allow less time, so report the problem to your Anthropic account team the moment you see it. The limit covers Sealed Safety Data in customer-owned storage for Enterprise Frontier Safeguards (EFS), which is in beta.